Which field should your code branch on to learn what browser action Claude is asking for? Searching `input` won't help: for calls of `browser_toolset_20260801` on the Claude API, it carries only the parameters of the action. Each action is a member tool of the toolset, and the `tool_use` block states the member tool in `name`. A request to open a page thus has these fields, plus `navigate`'s own parameters in `input`:

```json
{"type": "tool_use", "name": "navigate", "toolset_name": "browser"}
```